A price list that an agent must consult can be handed to a Claude Managed Agents session as seeded input. The agent can read it but cannot modify it, because seeded files are read-only. The developer first uploads the list with the Files API and then references the upload as a resource of type `file`, written `{type: "file", file_id, mount_path}`.